**The sandbox integration pattern for MCP programmatic tool calling**

Model Context Protocol (MCP) programmatic tool calling, or code mode, lets model-written code call MCP tools from a sandbox, and its integration pattern does not change with the sandbox. First the host injects function stubs, the functions generated from tool schemas that the script calls. Next it intercepts calls to those stubs over an in-process or stdio channel. Finally it dispatches them to MCP servers as `tools/call` requests. Because the channel is in-process or stdio, the sandbox's network permissions can stay fully denied.